# Troubleshooting: an agent proxy destination is gone and nobody remembers deleting it

**Symptom.** A Claude Code agent proxy destination no longer exists. A destination is a server to which a rule can send a session's allowed outbound requests in place of the host each request names.

**Step 1: find out how the destination was set up.** Query the Compliance API activity feed (`GET /v1/compliance/activities`) and locate the `ccr_agent_proxy_destination_created` activity whose `destination_id` (for example "apd_01HX...") matches. Note these fields:

- `profile_id` (for example "capp_01HX...") is the agent proxy profile that owns the destination.
- `client_tls_credential_id` (for example "apc_01HX...") is the managed credential presented as the client certificate on connections to the destination. It is optional and is unset when no credential is presented.
- `custom_ca_configured` says whether the destination has a certificate authority bundle for checking its server certificate.

**Step 2: read the deletion.** The `ccr_agent_proxy_destination_deleted` activity for the same `destination_id` points to one of three causes.

| What the activity shows | Cause |
|---|---|
| `deleted_with_profile` is true | The whole profile named in `profile_id` was deleted, and the destination went with it. |
| `cascade_trigger_credential_id` is set | A cascading DeleteAgentProxyCredential removed the credential that served as the destination's client TLS credential. |
| Neither is set | Someone called DeleteAgentProxyDestination directly. |

The two fields are never set together; at most one appears. In the cascade case, compare `cascade_trigger_credential_id` with the `client_tls_credential_id` noted in step 1. A credential rotation replaces the credential under a new identifier and repoints the destinations that referenced the old one, so the two IDs can differ if a rotation happened in between.